# Troubleshooting: the Claude Meetings assistant never appeared in a meeting

**Symptom.** A member expected the Claude Meetings assistant to join a call and take notes, and it did not show up.

**Where to look.** Query the Compliance API activity feed for three types:

```
GET /v1/compliance/activities?activity_types[]=meeting_assistant_access_failed&activity_types[]=meeting_assistant_started&activity_types[]=meeting_assistant_updated
```

A page can be shorter than `limit` while more results remain, so continue until `has_more` is `false`.

**Check 1: was the request refused?** A `meeting_assistant_access_failed` activity means a request was rejected. Its `reason` will be `not_authorized`, `feature_disabled`, `restricted_org`, `external_attendees`, `unverifiable` or `unspecified`. This type covers refused stop requests as well as refused start requests, so its presence alone does not prove that a start was blocked.

**Check 2: how was it asked to join?** On a `meeting_assistant_started` activity, `start_path` shows the route. The value `session` means the assistant was sent from the member's own app, and `scheduled` means it was joining from the member's calendar. `unspecified` is the remaining possibility.

**Check 3: did it reach a project?** The optional `claude_project_id`, shaped like "claude_proj_01HX...", names the Claude project that receives the notes. On the started record it is missing when the start failed before the assistant was tied to a project. Stopped and updated records also lack it when no project was tied.

**Check 4: did the join itself fail?** Find a `meeting_assistant_updated` activity whose `action` is `join_failed` and read `join_failure_reason`. The possible values are `not_admitted`, `wrong_account`, `verification_challenge`, `audio_check_failed`, `stopped_before_join`, `assistant_error` and `unspecified`. No other action sets this field, so records with `joined` or `ended` will not have a value there.